**Signing in to a disallowed Claude for Government tenant**

A contractor who supports several agencies may try to sign in to another agency's Claude for Government tenant from your network. If your proxy adds the `Anthropic-Allowed-Tenant-Ids` header and that tenant's ID is not listed in it, the attempt is refused at the sign-in screen rather than after authentication completes. The contractor gets two suggestions: switch to an authorized account, or contact their IT administrator. The refusal page carrying this guidance is titled **This account isn't permitted from this network**.